`marketplace.json`, the catalog file of a plugin marketplace, helps decide when Claude Desktop on 3P sees an update to an unpinned marketplace, meaning one with no fixed version. A change is either a new commit or any changed byte in a hosted `marketplace.json`, so timestamps should stay out of that file. A new zip published at the same URL goes unseen until `marketplace.json` itself changes.